**Three ways to get the ID of a project that bundles chats**

A CSV export in claude.ai, the Analytics API and the Compliance API each supply the ID needed to put Claude Enterprise project tags on a project that bundles chats. The browser's address bar is no help here, because the ID in such a project's claude.ai URL is a different one. Projects of this kind are called classic projects, and the ID to send to the beta Admin API begins with `claude_proj_`.